A language-practice app serves a chain of schools through Amazon Bedrock, and the chain has decided to stop using its own storage arrangement while keeping the Claude tutor running. The draft runbook says to flip the AWS setting first and update the application afterward.

That order is backward for Enterprise Frontier Safeguards (EFS), which isolates each end customer in their own Bedrock project. When an end customer leaves EFS, or loses approval, the platform starts by sending their requests without a project. Disabling enrollment comes second:

```bash
aws bedrock put-trusted-access-program-project-enrollment \
  --program-identifier anthropic-efs \
  --project-identifier "$PROJECT_ID" \
  --opt-in disabled \
  --region us-east-1
```

After the switch, any request that still names the project can fail with a 400 error, which is why the application changes first. The chain should also know what replaces the old arrangement: without EFS, Amazon stores and reviews the end customer's retained requests.